**`approve` and `deny` on spend limit increase requests**

The `approve` and `deny` methods of `client.organization().spend_limits().increase_requests()` in the Anthropic Rust SDK decide a spend limit increase request. `approve(IncreaseRequestApproveParams)` sends `POST /v1/organizations/spend_limit_increase_requests/{spend_limit_increase_request_id}/approve` and returns `IncreaseRequestApproveResponse`. `deny(IncreaseRequestDenyParams)` sends `POST /v1/organizations/spend_limit_increase_requests/{spend_limit_increase_request_id}/deny` and returns `SpendLimitIncreaseRequest`. The two awaited results therefore have different types.

```rust
// yes: IncreaseRequestApproveParams
client.organization().spend_limits().increase_requests().approve(yes).await;

// no: IncreaseRequestDenyParams
client.organization().spend_limits().increase_requests().deny(no).await;
```